# Questions and answers about human messages in Compliance API chat exports

These answers concern the Claude Compliance API endpoint Get chat messages, `GET /v1/compliance/apps/chats/{claude_chat_id}/messages`, which returns one chat's history in a `chat_messages` array.

**Why does a human message contain a text block with nothing in it?**
The block is probably one of the app's own notes for the assistant. The wording of those notes is left out of the export, so the block has `added_as_context` set to true and an empty `text`.

**Is all added context blank?**
No. Added text other than the app's own notes is exported, and it may include content chosen by the user or by their app.

**What does `added_as_context: true` establish?**
It shows that the block was attached to a human message as context for the assistant, and that the user did not enter it in the message box.

**Does `added_as_context: false` prove the person typed the words?**
It does not. The flag is always false on a message's last text block, on every assistant message, and on anything sent before 2026-10-09.

**How do older messages differ?**
For messages sent before 2026-10-09, the notes are exported in full, and the flag does not mark them.

**Which field tells when a human message was sent?**
The message's `created_at` is the send time for a human message. For an assistant message, the same field instead marks the completion of the last content block.

**Can older and newer messages be fetched separately?**
Yes. The `created_at` query object filters by creation time using RFC 3339 date-times: `lt` selects messages before a chosen time, and `gte` selects those at or after it.